**Q: Is there a scripted way to run the sample conversations for the commerce-agents telecom demo?**

A: Anthropic's anthropics/commerce-agents repository includes `scripts/smoke_chat.py` for this. Running `scripts/smoke_chat.py --vertical telecom` plays the telecom README's three storefront turns: a side-by-side plan comparison, an upgrade eligibility question, and a switch to the Unlimited plan. Running `scripts/smoke_chat.py --vertical telecom --merchant` plays the five portal turns instead. One condition matters in the portal sequence. The third turn, "That's fine — apply it.", applies nothing until the staged change is approved on its card. The last two turns, a device restock and a net adds breakdown, follow that approval.